# Python cheat sheet: three calls for managing member spend

These Python SDK snippets are for Claude Enterprise organizations and share one client, used with an Enterprise Admin API key.

```python
import anthropic

client = anthropic.Anthropic()
```

## Rank members by spend (Usage and Cost Analytics API, `read:analytics`)

```python
cost_rows = client.beta.organization.analytics.cost.list(
    starting_at="2026-06-01T00:00:00Z",
    actor_types=["user_actor"],
    group_by=["actor"],
    limit=1000,
)

for cost_row in cost_rows:
    actor = cost_row.group.actor
    if actor is not None and actor.type == "user_actor":
        print(f"{actor.user_id}: {cost_row.cost.amount}")
```

Every member has one row, ordered from highest spend downward by default. Besides the user ID, a row offers `group.actor.email_address`. Read `cost.amount` as minor units of `cost.currency`, such as cents. Test the actor for `None` and for the `user_actor` type before reading its ID.

## Read several caps at once (Spend Limits API, `read:spend_limits`)

```python
effective_limits = client.beta.organization.spend_limits.effective.list(
    user_ids=["user_01AbCdEfGh", "user_01JkLmNoPq"], limit=100
)

for effective_limit in effective_limits:
    scope = effective_limit.scope
    if scope.type == "user":
        amount = effective_limit.amount or "unlimited"
        print(f"{scope.user_id}: {effective_limit.period_to_date_spend} of {amount}")
```

The effective limit is the one that applies to the member. Check `scope.type` before using `scope.user_id`. The `or "unlimited"` fallback labels a null cap, while the string `"0"` (included usage only) prints unchanged.

## Approve a request for a higher limit (Spend Limits API, `write:spend_limits`)

```python
increase_request = client.beta.organization.spend_limits.increase_requests.approve(
    "slir_01AbCdEfGhIjKlMnOpQrSt", amount="75000", suppress_notification=True
)
```

Pass the request ID and the new cap as a string in minor units. To refuse, call `increase_requests.deny` with that ID and no amount. Include `suppress_notification=True` when your own system informs the requester.